Rahul tried to jump into one of his unattended Claude Code jobs at the very moment it was restarting. His older version simply failed, and he got used to counting to thirty and trying again.

He was running `claude attach`, the shell command that opens the full conversation of a background session, which is a Claude Code session that keeps running without a terminal attached:

```bash
claude attach <id>
```

Claude Code v2.1.205 changed how the command treated a restarting session. Instead of failing, it began waiting up to about 60 seconds and showing a status line naming why. The wait had that limit and was not open-ended. A related change came in v2.1.210, when the command also began waiting while the background service is starting or reconnecting. Background sessions are managed in agent view, which is in research preview.